**Troubleshooting the helpers in the session memory compaction recipe**

These entries concern the Python helpers in the Claude Cookbook's session memory compaction recipe (January 2026), which summarizes long Claude conversations in the background.

**Prompt caching is not taking effect.** Check whether your messages change shape between requests, because caching on the Claude API needs an identical message prefix structure. The recipe's `add_cache_control(messages)` helper locates the last user message, then rebuilds every message with its content as a list:

```python
content_block: TextBlockParam = {"type": "text", "text": text}
if i == last_user_idx:
    content_block["cache_control"] = {"type": "ephemeral"}
cached_messages.append({"role": msg["role"], "content": [content_block]})
```

Here `last_user_idx` is the index of the final user turn. Earlier user messages and assistant messages carry no marker. That is intended, since marking the last user message follows the standard API call pattern.

**Analysis text shows up in the summary.** The recipe's summarization prompt asks for an analysis in `<think>...</think>` tags. Pass the output through `remove_thinking_blocks(text)`, which is built on these lines:

```python
matches = re.findall(r"<think>.*?</think>", text, flags=re.DOTALL)
cleaned = re.sub(r"<think>.*?</think>\s*", "", text, flags=re.DOTALL).strip()
return cleaned, "".join(matches)
```

Keep `re.DOTALL`, which lets the pattern match blocks that span several lines.

**The cleaned summary is a tuple.** The helper returns the cleaned text and the joined removed blocks, so unpack both values:

```python
cleaned, thinking = remove_thinking_blocks(text)
```

**Token numbers look imprecise.** The `estimate_tokens(text)` helper simply returns `len(text) // 4`. It assumes 1 token per 4 characters and is described as rudimentary, so it gives an estimate and nothing more exact.